**Q: I'm new to ActiveCampaign and our contacts are a jumble of lists and tags. Which part of the ActiveCampaign plugin for Claude helps me sort that out?**

That job belongs to contact-operations. This component of the plugin manages five kinds of things in ActiveCampaign: contacts, lists, tags, segments and custom fields. It is meant for a user who wants to organize contacts, perform bulk operations across many of them, or clean up data. For someone still learning the platform, contact-operations is also intended for understanding segmentation strategy, meaning how to divide contacts into groups.